The Code with Claude London session "When code is a commodity, what actually matters in product development" separates the easy work from the hard work across the three builds it covers. According to the session's description, code was the easy part. The hard part, by the same account, came down to three things: product judgment, context engineering and knowing what to build.